On onboarding day at a call center, an administrator tries to add forty new hires to a group in the company's Claude organization and the request errors out. He assumes nobody was added, yet several new hires say they are already in the group.

The Claude Compliance API records this situation as `group_member_addition_failed`, and the type comes with a caveat. It means a request to add members to a group failed, but some of the requested members may have been added before the failure. The event is no proof that the group is unchanged.

```http
GET /v1/compliance/activities?activity_types[]=group_member_addition_failed
```

He should compare the group's current membership with his list of forty before deciding whom to add again. Any alerting script built on this activity type should likewise treat the event as a possibly partial change.